Compare two strings your code could return after a client tool hits a rate limit on the Claude API: `"failed"` and `"Rate limit exceeded. Retry after 60 seconds."` With the first, Claude has to guess at the cause and the next step. The second gives both, so Claude can adapt or recover. Write the `content` of every `tool_result` block marked `"is_error": true` in that second, instructive style.